**Q: I've started using Anthropic's Small Business plugin for Claude, and I'm curious where its skills tend to slip up. Is there one mistake they make more than any other?**

The plugin's own guidance names one. The file `small-business/shared/absent-is-not-zero.md`, in Anthropic's knowledge-work-plugins repository on GitHub, describes what it calls "the single most common way these skills produce a confident wrong answer." A field comes back empty, zero, truncated or untracked, and the skill takes that as a fact about the business when it is really a fact about the data. The answer looks clean and confident, and it errs in the direction that hides the problem. The file calls this the worst direction, because nothing in the output looks like it needs checking.